An astronomer recommends Anthropic's research tools to a new collaborator, who spends ten minutes hunting for a separate program to download. The collaborator had heard there was a desktop application and assumes installing it is the first step.

The place to look is Claude itself. Claude Science, a beta that adds scientific research tools to Claude, has been offered as a standalone desktop app, and access is moving from that app into Claude. The collaborator can use it by opening claude.ai/science.

Two conditions apply. Claude Science is rolling out on Pro, Max, Ultra, Team, and Enterprise plans, so the collaborator needs one of those. On a Team or Enterprise plan, an Owner or Primary Owner must also turn the feature on for the organization.